**Guard the whole stream, in both languages**

An error handler around just one line of stream handling can miss a tool-input parse failure on Claude API tools that set `eager_input_streaming`. In TypeScript, the SDK materializes the input when `content_block_stop` arrives, so the rejection lands on the `for await (const event of stream)` loop or, if the code does not iterate, on `await stream.finalMessage()`. Both belong inside one `try`. In Python the equivalent scope is the full `with client.messages.stream(...)` block, and the exception coming from the stream iterator is `ValueError`.